# The token exchange between Claude Tag and an authorization server

Claude Tag can reach your APIs through an OAuth 2.0 authorization server that you run. Claude presents a short-lived identity token, which names your organization and the agent making the request (Claude's identity in one Slack channel), and your server answers with one of its own access tokens.

The request is a standard JWT bearer grant as defined in RFC 7523. It reaches the token endpoint as an HTTPS `POST` with `Content-Type: application/x-www-form-urlencoded` and `Accept: application/json`, and its form body has this shape:

```text
grant_type=urn:ietf:params:oauth:grant-type:jwt-bearer&assertion=<identity token>[&resource=<resource>][&scope=<scopes>]
```

The bracketed fields, `resource` (RFC 8707) and `scope`, are present only if an admin set them when connecting the server.

Neither `client_id` nor `client_secret` appears in the request. The server therefore needs one client, registered for Anthropic's issuer, that accepts this grant with no client authentication. Other organizations are kept out by the subject check, the server's confirmation that each identity token belongs to your organization. The endpoint has to answer directly, because the request doesn't follow redirects, and the exchange must complete within about 10 seconds.

Verification uses a standard JWT or OIDC library, configured with the issuer `https://identity.anthropic.com/agents`, the JWKS URL `https://identity.anthropic.com/agents/jwks.json`, the **Audience** value shown in the console, and the expiry check on `exp`. The token's `typ` header may be `oauth-wag+jwt` or `JWT`, and both must pass. Some libraries reject `oauth-wag+jwt` until you configure them to allow it.

A server that approves the grant returns `200` with a JSON body holding `access_token`, `token_type` and `expires_in`, the last in seconds. The `token_type` value is `Bearer`, compared without regard to case, and the field may be left out.